# Briefing: Skilljar history, personal accounts and Claude Academy enrollments

Skilljar is the former course site, and members can bring courses from it into Claude Academy. Administrators who read enrollments through the Admin API (`GET /v1/organizations/academy/enrollments`) should know how that history and a member's own account choices shape the list.

**Which enrollments appear.** Only enrollments of current members that count toward your organization are listed. Two events compete, and the one that happened first wins:

| First event | The enrollment counts toward |
| --- | --- |
| The member enrolled on Claude Academy | The organization or personal account they were signed in to at enrollment |
| The member brought the course over from Skilljar | The organization or personal account they were signed in to when they first brought courses over |

When at least one of those brought-over courses counts toward your organization, courses arriving from Skilljar afterward can count as well.

**How the list grows or shrinks later.** A member can move an enrollment from a personal account to your organization, and it then counts toward the organization. Deleting Claude Academy data or the Claude account deletes the member's enrollments.

**How to read the dates.** The `created_at` field is the time of first enrollment. For a course that came from Skilljar, it carries Skilljar's date, so it doesn't tell you when the course was brought over.

For any enrollment, judge completion by `status.type`. The `status.completed_at` field accompanies only the `completed` status, and it is `null` when the date isn't known:

```json
{ "status": { "type": "completed", "completed_at": null } }
```

This member finished the course, although no date can be reported.